**Q: How should I go about making a revision guide with AI so it really helps my students?**

Claude Academy's AI Fluency for Educators course starts with setup. Describe how your students typically study, which study aids have worked well or poorly, and whether the guide is for independent study or guided review.

Then work with the AI to identify the key concepts students must master, develop self-check questions at varying difficulty levels, anticipate common misconceptions, and connect the material to other course topics. Evaluate whether the guide truly helps students learn independently.

Before sharing it, ensure the answer keys are accurate, verify alignment with your assessments, check accessibility and clarity, and look for citations that are needed.